The upload form field `expires_in_seconds` schedules automatic expiry for a Claude Files API file. It takes an integer from 3,600 (1 hour) to 7,776,000 (90 days). Omit it and the file persists until removed with `DELETE /v1/files/{file_id}`. Expiry manages a file's lifecycle and does not guarantee deletion at that moment: the underlying content may be retained for a limited period afterward for safety review before it is permanently deleted.